**Q: I bounce between Claude and a couple of other AI tools and keep re-explaining my projects. Someone mentioned XMemo. What is it?**

XMemo is a plugin listed in the Claude marketplace, and its listing describes it as "the Memory OS for AI agents." According to the listing, the plugin gives Claude a memory that you, the user, own, and Claude shares that memory with your other AI tools. The stated aim is that you can switch from one AI to another and keep your projects, decisions, preferences, and progress. That matches the problem you describe, since the memory is meant to carry over when you change tools.